**I figured rotating everything is safest, so after a tunnel ID fix I'd revoke the CA on our correct Claude Enterprise MCP tunnel too. Any objection?**

Yes, don't do that. The cleanup after a domain or ID correction revokes a certificate authority (CA) only on the wrong tunnel, meaning the other tunnel whose ID or tokens you used, that setup ran for, or that lists your CA. Requests fail immediately on any install whose CA is revoked while in use, so the move could take down the install you just repaired. The wrong tunnel has its own limit: each token or CA that one of its installs still uses has to stay. On the correct tunnel, the cleanup has an Owner revoke the setup tokens that you got.